# Code review: building plugin history from Compliance API activities

This Python code processes activities already fetched from `GET /v1/compliance/activities`, oldest first.

```python
def apply(a, served):
    if a.get("type") == "claude_plugin_served_version_updated":
        served[a["plugin_id"]] = a["to_plugin_version_id"]
        print("changed from", a["from_plugin_version_id"])

def same_content(a, b):
    return a["scan"]["scan_id"] == b["scan"]["scan_id"]
```

**Missed changes.** A `claude_plugin_version_created` activity with `became_served_version` true means the new version was served immediately, and there may be no `claude_plugin_served_version_updated` record for it. When the field is false, the served version did not move, and a later promotion arrives as `claude_plugin_served_version_updated`.

**The previous version.** `from_plugin_version_id` is unset when the plugin had no served version, so direct indexing is unsafe. It equals `to_plugin_version_id` when the update kept the served version, which makes "changed" wrong in that case.

**Content comparison.** `same_content` takes two `claude_plugin_security_scan_override_updated` activities, which record a plugin version being allowed despite its security scan's verdict, or that allowance being revoked. A scan ID identifies a scan, whereas `scan.content_hash` fingerprints the scanned files, and equal hashes mean equal content. The hash is null for a scan that had not completed or was recorded before fingerprints were kept, and `scan` itself can be null.

**Two IDs.** The snapshot's `scan.scan_id` departs from the activity's top-level `scan_id` when a newer completed scan had replaced the allowed one or the allowed scan was no longer on record.

```python
def apply(a, served):
    kind = a.get("type")
    if kind == "claude_plugin_version_created" and a.get("became_served_version"):
        served[a["plugin_id"]] = a["plugin_version_id"]
    elif kind == "claude_plugin_served_version_updated":
        before, after = a.get("from_plugin_version_id"), a["to_plugin_version_id"]
        served[a["plugin_id"]] = after
        if before != after:
            print("changed from", before, "to", after)

def same_content(a, b):
    x = (a.get("scan") or {}).get("content_hash")
    y = (b.get("scan") or {}).get("content_hash")
    return None if x is None or y is None else x == y
```